# Self-check: stop reading or keep reading?

Each item describes a moment in a Python event loop for a Claude Managed Agents session created with `async_tools={"type": "enabled"}`, where the agent can continue while tool calls are open. Decide what the client does, then compare.

**1. `session.status_idle` arrives with `stop_reason.type` equal to `requires_action`.**
Keep reading. This is the one idle that doesn't end the turn.

**2. `session.status_idle` arrives with another stop reason, and `stop_details` is present.**
Stop, because the turn is over. Read `event.stop_details.type` to learn why it stopped early, for example a refusal.

**3. `session.status_terminated` arrives.**
Stop. Termination ends the turn too.

**4. `session.error` arrives.**
Keep reading. The scripts through which the agent calls its tools can stay open, so report the message and wait for more events.

```python
def turn_is_over(event) -> bool:
    if event.type == "session.error":
        print(f"Session error: {event.error.message}")
    elif event.type == "session.status_idle":
        if event.stop_details:
            print(f"Stopped early: {event.stop_details.type}")
        return event.stop_reason.type != "requires_action"
    return event.type == "session.status_terminated"
```

**5. The client keeps its handled event IDs and approvals in in-memory sets and replays history on each connection. A colleague wants to run two turns at once with it, or point it at a session that another process created.**
Neither use is covered. A client of this design is meant for one turn at a time, on a session that its own process created.

**6. After a reconnect, the same client starts a custom tool call that came from a subagent thread that has since terminated.**
This is a known gap in that design. The client drops such calls only if it also tracks `session.thread_status_terminated` events.